In `tres-asset-balance-validation`, the TRES Finance plugin skill for Claude Code that checks wallet balances against DeBank, summing a native token's TRES balances across chains is a rare fallback. It is done only when DeBank returns fewer entries than TRES for the same symbol, which can happen if DeBank merges certain bridged token balances. When Claude aggregates, it adds a note like `"Aggregated: ETH (eth) + ETH (arb)"`.